A sell-side associate has to produce a write-up on a retailer ahead of its quarterly results and doesn't want to design the document from a blank file. Anthropic's GitHub repository anthropics/financial-services holds a partner-built plugin from S&P Global, and one of its skills is earnings-preview-beta. Inside that skill's folder is `report-template.md`, at `plugins/partner-built/spglobal/skills/earnings-preview-beta/report-template.md`. The file is the HTML template for an earnings preview covering one company. It serves as the foundation of the report: the data, the charts and the narrative are customized using the research gathered in the skill's Phases 1-5. S&P Global provides the plugin's skills as-is and does not guarantee that outputs or data are correct, so the associate should verify the finished report before circulating it.